An open-source maintainer runs a Python service that asks Claude for a digest of open issues by sending a message to an existing session. She wants that step to show up in her monitoring under a name she chose, with the Claude activity grouped beneath it.

OpenTelemetry spans, which each record one operation, provide this grouping when the Anthropic Python SDK is called inside one of them. Get a tracer with `trace.get_tracer("my-service")`, then wrap the call in `with tracer.start_as_current_span("summarize_issues"):`. Her `summarize_issues` span then contains the SDK span, which in turn contains the API span. The call below uses `client.beta.sessions.events.send`, under the SDK's `beta` namespace, and assumes that `client` and `session` already exist and that a tracer provider was registered first.

```python
from opentelemetry import trace

tracer = trace.get_tracer("my-service")

with tracer.start_as_current_span("summarize_issues"):
    client.beta.sessions.events.send(
        session.id,
        events=[{"type": "user.message", "content": [{"type": "text", "text": "Summarize the open issues"}]}],
    )
```